To run `scripts/download_cli.py` from claude-agent-sdk-python in a sandbox, four environment variables are set under `env -i`: `HOME`, `PATH` with the stub directory first, `MARKER` and `CLAUDE_CLI_VERSION`.

```bash
cd $SB/repo
env -i HOME=$SB/home PATH=$SB/stub:/usr/bin:/bin MARKER=$SB/m \
    CLAUDE_CLI_VERSION=2.1.208 .venv/bin/python scripts/download_cli.py
```

Here `$SB` is a directory made by `mktemp -d`. It already holds copies of the four build scripts and a `src/claude_agent_sdk/_cli_version.py` file with a sample `__cli_version__` pin. This command is the last step of the harness in the repository's verify skill.